The pre-flight checklist in the anthropics/claude-code-playground pull request template ends with a rule on automation. A pull request must not add automation that pushes to the public repository, and it must not add automation that opens pull requests (PRs) against it. The repository is a playground of Claude Code setups, skills and demos maintained by the Anthropic DevRel team. The final checkbox in `.github/pull_request_template.md` is:

```markdown
- [ ] No automation added that pushes to, or opens PRs against, the public repo
```